The `reg-gap-analysis` skill, part of the AI Governance plugin in Anthropic's claude-for-legal repository, places each AI regulatory requirement in one of eight categories. Transparency covers disclosures about AI use to users, employees or affected parties. Impact assessment is documentation required before deployment. Human oversight means mandatory human review, override or appeals mechanisms. Accuracy / testing includes bias testing, accuracy documentation and validation. Governance spans registration, record-keeping and designated responsible persons. Vendor flow-down concerns obligations passed down to AI vendors or up from them. Prohibited practices are outright bans on specific AI capabilities or uses, and Rights are what affected parties can request or invoke.